**`uses_llm_fields` and `uncompilable` in the Claude Cookbook content policy enforcement pipeline**

`uses_llm_fields` and `uncompilable` mark two limits of the Claude Cookbook content policy enforcement pipeline, and both should stay visible in production. A compiled rule carrying `uses_llm_fields` rests on model judgment, even though the rule engine itself is deterministic. Policy clauses in a ruleset's `uncompilable` list need systems that the pipeline doesn't have. An excerpt of a synthetic rule that depends on a model-judged field:

```json
{
  "id": "custom_signup_bonus_over_1000_nj_block",
  "action": "block",
  "uses_llm_fields": true,
  "when": {"field": "signup_bonus_over_1000", "op": "eq", "value": true}
}
```